Graham Walker, MD, is an emergency medicine physician and a co-founder of MDCalc and Offcall. He is a featured speaker in Anthropic's on-demand webinar "Claude Code for Healthcare: How Physicians Build with AI," which presents him as one of the physicians using Claude Code to build clinical applications.